**Timeline: How AI's Usefulness Changed, as Described by Epic's Seth Hain**

Seth Hain, SVP of R&D at Epic, the company behind MyChart, spoke with Jonathan Dahlberg, head of Anthropic's applied AI team, at Anthropic's "The Briefing: Enterprise Agents". The event featured leaders from some of the world's largest organizations discussing how they were scaling AI adoption. The periods below count back from that conversation and reflect Hain's account.

**The last five or six years.** People using AI personally have moments of surprise when they realize what it has become capable of. Hain said those moments came faster and faster and built on each other, as both the core models and the agentic tooling, which he defined as the layer above the models, improved.

**An early release (no date given).** Epic shipped a summarization of the medical record with links to the parts of the record where clinicians could verify it. Hain offered it as an example of his point that organizations must be able to evaluate AI before production and keep monitoring it. He said it laid a foundation of confidence for the move to more agentic capabilities.

**12 to 24 months earlier.** AI helped in segments of a day or workflow. It saved physicians time completing notes from the exam-room conversation and saved Epic staff time finding information in a knowledge base. The help was narrow, so people spent roughly the same total time and could not add truly new work.

**The last eight to 12 weeks.** Points where a human had to jump in became fewer. Agents gained a contiguous block in which to work and produce a result someone could engage with, which Hain thought was why AI felt qualitatively different.

**Looking forward.** Hain and Dahlberg also discussed what had surprised Epic in deploying AI and what was ahead for healthcare in 2026.